**Q: My impression is that Datadog sees Temper as useful for more than just running agents. Is that right?**

Yes. Temper is Datadog's kernel that verifies agent-written specifications and deploys the systems they describe. Sesh Nalla, VP of engineering at Datadog, said in Anthropic's July 21, 2026 article that "the surprise was it started to feel more general than agent infrastructure." His reasoning was that "a lot of software, if you squint, is just control logic around database APIs," and he listed state, policies around mutation, lifecycle transitions and integrations with external systems. His claim has a condition: Temper could be universal in the sense that it can be applied to any software that has that shape.